**Reusing Cursor, Copilot and other rules in Claude Code**

A project that already has rules for another coding tool can carry them into the `CLAUDE.md` that Claude Code generates. Cursor rules (`.cursor/rules/` or `.cursorrules`) and Copilot rules (`.github/copilot-instructions.md`) are picked up with no extra setup. To include `AGENTS.md`, `.devin/rules/`, `.windsurf/rules/` or `.windsurfrules`, and `.clinerules` as well, first set `CLAUDE_CODE_NEW_INIT=1`. The relevant parts of the files that are read go into the generated `CLAUDE.md`. The command that does this is:

```text
/init
```